**Task budgets in brief**

A task budget is an amount of tokens that a developer gives Claude for a full agentic loop on Claude Platform. Two properties define it. Its scope is the whole loop, from start to finish of the agent's work, and its nature is advisory. The purpose is self-regulation: with the budget in hand, the model is helped to manage itself over long agentic tasks.